**"Remote Control could not verify the signed-in account — run /remote-control to reconnect". Fix?**

Run `/remote-control` in your Claude Code session. Doing so starts a new Remote Control session under whichever login is current. Remote Control is what connects claude.ai/code or the Claude app for iOS and Android to a Claude Code session on your own machine.

This account-verification message is related to another Claude Code message, `Previous session is unavailable — run /remote-control to start a new one`, and the two share that remedy. If you have dealt with either one before, handle the other the same way.